**Q: I was told developers can't exclude our company's managed CLAUDE.md in Claude Code. So anything I write there is guaranteed to reach Claude, right?**

Only half of that holds. Developers can't drop the managed CLAUDE.md with `claudeMdExcludes`, the Claude Code setting that skips other CLAUDE.md files by path or pattern. However, a developer can start a session with CLAUDE.md loading turned off entirely, and such a session doesn't load your managed content either. So the managed file isn't a guarantee. Use it for guidance you'd like Claude to follow, and put rules that must hold into managed settings, for example `permissions.deny` to block specific tools, commands, or file paths. The client enforces those settings whatever Claude decides to do.